**Q: First time in the Claude Console. Where do I click to make an MCP tunnel?**

Go to the MCP tunnels page:

```
platform.claude.com/workspaces/default/resources/mcp-tunnels
```

Check the workspace picker in the sidebar before doing anything else. Every MCP tunnel belongs to exactly one workspace, so select the workspace you want there. Then click **New tunnel** and enter a name.

An MCP tunnel is what lets Claude reach a private MCP server with no public port. The feature is in research preview on Claude Platform, so you need to have requested access, and your Console role must be one that can manage MCP tunnels.